The Claude Code status line is a customizable bar at the bottom of the interface, driven by a shell script that you configure. Claude Code runs the script, passes JSON session data to it on stdin, and displays whatever the script prints to stdout. This Bash script uses `jq`, a command-line JSON parser that you may need to install, to read that input and print the model name:

```bash
#!/bin/bash
input=$(cat)
MODEL=$(echo "$input" | jq -r '.model.display_name')
echo "[$MODEL]"
```